Adam Driussi, CEO of the Australian AI and data analytics company Quantium, spent significant time building his own digital twin and a digital advisory board. According to Quantium executive Justin Spratt, speaking in a Q&A with Anthropic, that work forms some of the teaching material for AI Executive Edge, the firm's peer-to-peer generative AI training masterclass for CEOs and other C-suite executives.